Halfway through connecting a project-tracking service to Claude, a freelance designer on the Max plan meets a setting she doesn't understand. It already has a value picked, and she is tempted to change it just in case.

The setting is **OAuth client** in the **Add custom connector** dialog, where a remote MCP (Model Context Protocol) server is added by URL. It chooses how Claude identifies itself to the server's authorization server, the part that handles sign-in. It appears unless **API key** or **No sign-in** is chosen, so her OAuth sign-in brought it up.

She should keep the option Claude selected unless the server's documentation says otherwise. The choices are **Claude's OAuth client (CIMD)**, **Automatic registration (DCR)** and **Your own OAuth client**, which some forms of the dialog label **Use Claude's published identity**, **Register automatically** and **Use your own OAuth client**.